A group accountant oversees two sister companies whose records disagree about how much one owes the other. In the same week, the payables detail does not tie to the main ledger. The reconciliation skill in the Finance plugin for Claude handles both problems. It reconciles accounts by comparing GL (general ledger) balances to subledgers, bank statements or third-party data. Its stated uses include bank reconciliations, GL-to-subledger reconciliations and intercompany reconciliations. The dispute between the sister companies is an intercompany reconciliation, and the payables mismatch is a GL-to-subledger one. He can supply the balances by connecting the ERP via MCP, pasting data or uploading files. The Finance plugin's listing says qualified financial professionals should review all outputs before use in reporting or filings.